A freelance developer named Lucía wrote a parser that loops directly over the JSON she gets when listing environments from the Claude API. The loop fails, because she assumed the body would be a bare array.

The response of List Environments, the beta endpoint `GET /v1/environments`, is an object with two fields. The first, `data`, is the array she wants: it holds `BetaEnvironment` objects, one per environment. The second, `next_page`, is either a string or `null`. In shortened form, a response looks like this:

```json
{
  "data": [
    {
      "id": "env_011CZkZ9X2dpNyB7HsEFoRfW",
      "name": "python-data-analysis"
    }
  ],
  "next_page": "page_MjAyNS0wNS0xNFQwMDowMDowMFo="
}
```

Lucía should iterate over `data`, then read `next_page`. A string there is the token for fetching the next page, sent as the `page` query parameter, while `null` means the list is finished.